**Q: Checklist before deploying an MCP tunnel?**

MCP tunnels on Claude Platform (research preview on the Claude API) need five things in place:

1. You need somewhere to deploy, either a Kubernetes cluster or a VM that has Docker and Docker Compose.
2. You need a tunnel, created in the Claude Console, through the API, or by the Helm chart's setup hook at install time.
3. The tunnel stack (cloudflared plus Anthropic's proxy) needs a way to authenticate to the Tunnels API, using programmatic access (recommended) or manual credentials.
4. At least one Model Context Protocol (MCP) server must be running in your private network.
5. Outbound connectivity must be open to `api.anthropic.com`, the tunnel edge and your upstream MCP servers.